# Incident review: requests failed once a search tool was added

**What changed.** A help-desk bot written with the Python SDK sent pre-fetched articles to `claude-opus-5-6` through the Claude Messages API. Each article was a `search_result` block (a content block with `source`, `title` and citable text) placed in the user message with `citations={"enabled": True}`. The team then added a `search_knowledge_base` tool for follow-up lookups, and requests that contained a tool result began returning errors.

**First theory, ruled out.** An engineer suspected that the two delivery methods were incompatible. They are compatible: top-level results and tool-returned results can share a conversation, and Claude cites from either kind.

**Cause.** The new tool handler omitted the `citations` field. Citations are disabled by default, so the request mixed enabled and disabled results. The setting is all-or-nothing across a request, and a mixture is an error.

**Fix.** The handler now sets the field on every result it returns:

```python
from anthropic.types import (
    SearchResultBlockParam,
    TextBlockParam,
    ToolResultBlockParam,
    ToolUseBlockParam,
)

call = ToolUseBlockParam(
    type="tool_use",
    id="toolu_01A09q90qw90lq917835lq9",
    name="search_knowledge_base",
    input={"query": "Acme Dashboard pricing plans"},
)

answer = ToolResultBlockParam(
    type="tool_result",
    tool_use_id="toolu_01A09q90qw90lq917835lq9",
    content=[
        SearchResultBlockParam(
            type="search_result",
            source="https://docs.company.com/pricing",
            title="Pricing Plans",
            content=[TextBlockParam(type="text", text="Enterprise plan: custom pricing.")],
            citations={"enabled": True},
        )
    ],
)
```

`call` belongs in the assistant turn and `answer` in the `user` turn after it. The `tool_use_id` matches the call's `id`.

**Also caught in review.** A draft placed a plain text note beside the search result inside the `tool_result`. That would return a validation error, because a tool result containing one `search_result` must contain only `search_result` blocks. The note moved into the result's own `content` array, where it is also citable.